A Connector Request Block in a Claude Enterprise organization stops members from asking for one directory connector in claude.ai until it is removed. Three actions remove it: calling the Delete Connector Request Block endpoint, approving the Connector Request for that connector, or an owner enabling the connector in claude.ai. The Connectors API, which covers these blocks, is in beta.